**Q: Where can I confirm that Claude Code dropped an MCP tool because its name is too long?**

Look in the debug log. Start a session from your shell with debugging on:

```bash
claude --debug
```

In a session started that way, Claude Code writes a message to `~/.claude/debug/<session-id>.txt` when an MCP server lists a tool whose full name exceeds the 128 characters the Claude API accepts:

```text
Tool "mcp__<server>__<tool>" is not sent to Claude: its name has <N> characters and the API accepts at most 128
```

The line gives the tool's full name and its character count. That tool is left out of what Claude receives, while the server's other tools keep working. Versions before v2.1.292 sent the tool anyway.